**Q: Our help desk has a new email address. Do I have to delete the old internal help contact in Claude and start over?**

Deleting it isn't necessary. Open the Internal help contact section, edit the fields, and save again. That works for the Email field, the Name (optional) field, or both. Primary Owners and Owners on Claude Team and Enterprise plans can make the change.

The rules from the first setup still hold: the contact must be an email address, not a link, without accented or non-Latin characters, and the name can run up to 100 characters. Check the new address before saving, as no confirmation email goes out. This contact is whom members see in Settings > Account for questions about access, seats, and features your organization manages.